Cyera is a company whose AI security platform finds and classifies an enterprise's data. The platform maps three things about that data: what is sensitive, where it lives, and who can access it. Cyera is also a Claude customer, and Anthropic's customer Q&A with the company features Joe Tustin, its Principal Technologist for Applied AI, and Steve Klementowski, its VP of AI.